Marcus, a finance systems manager at a retail chain, has pitched an AI tool for month-end work. His next meeting is with the head of IT and the person who signs off on the books, and he expects both to ask hard questions before anything is installed.

Anthropic's webinar "How finance teams use Claude Cowork", available on demand, is meant to cover that ground. Anthropic says it offers practical answers on data handling, controls and audit trail, along with the rollout questions that a company's IT team and Controller are going to raise about Claude Cowork. The speakers are Lisa To, Head of Finance Systems and Transformation Office at Anthropic, and Tim Ross, Finance AI Product Lead at Anthropic. Marcus can watch it before the meeting and note what it says on each of those four topics.